# Troubleshooting: Claude API calls and zero data retention (ZDR)

Under legacy zero data retention (Legacy ZDR), Anthropic does not keep customer prompts or responses at rest after it returns the API response, other than where law or the fight against misuse requires it. The entries below cover surprises that come with this arrangement.

## Requests from the browser are rejected

**Symptom:** Front-end code in a web application calls the Claude API directly, and the API refuses the cross-origin (CORS) request.

**Cause:** The organization has a ZDR arrangement. Such organizations cannot call the Claude API straight from a browser.

**Fix:** Have the browser talk to your own back end, and let the back end send the request to the Claude API.

## A new organization does not have ZDR

**Symptom:** One organization under an account has ZDR, and a second one, created later under the same account, does not.

**Cause:** ZDR is enabled per organization on the Claude API, Claude Platform on AWS, and Claude Models on Google Cloud (Anthropic managed). Sharing an account with an enabled organization does not extend the arrangement.

**Fix:** Ask your Anthropic account team to enable ZDR for the new organization, and repeat the request for any further ones.

## It is unclear whom to ask for ZDR

**Cause:** The contact depends on the platform.

**Fix:** Claude API customers go to the Anthropic sales team. Customers on Claude Models on Google Cloud (Anthropic managed) or Claude Platform on AWS go to their Anthropic account representative.